Aging out silently is the single most common way a request for quotation (RFQ) joins the unbid book, according to the bid/no-bid reference in the Claude for Manufacturing plugin. Quoting with exclusions and deliberately dropping a job are both decisions, and they remain the estimator's to make. So once the configured interval passes with no customer reply, the inquiry is brought into view with its provisional recommendation and open questions, without being cancelled, declined, closed or no-bid. The plugin's `customer-inquiry-intake` skill calls such an inquiry stale.